The ap-processor skill, part of Anthropic's Small Business plugin, shows suspected duplicate bills to the owner as pairs and names where each copy came from. Its sample wording is "emailed 3/2 as PDF, also on the March statement". The owner makes the decision. The check surfaces duplicates and does not delete them, because some vendors legitimately bill identical amounts monthly.